Suppose you asked Claude to run `touch ~/sandbox-probe` to test Bash sandboxing in Claude Code, and the file now exists in your home folder even though the sandbox was supposed to block the write. Remove the file, then look at whether sandboxing is on and whether its required programs are present, such as bubblewrap and socat on Linux and WSL2. The place to check both is the panel opened by the `/sandbox` command.